**Q: How does the 3-statement-model skill want scenario switching set up, and what does each case stand for?**

A: The switch is a dropdown. The 3-statement-model skill in Anthropic's anthropics/financial-services repository tells Claude to use a scenario toggle in the Assumptions tab together with CHOOSE or INDEX/MATCH formulas. Three scenarios are defined. The Base Case reflects management guidance or consensus estimates. The Upside Case assumes above-guidance growth and margin expansion. The Downside Case assumes below-trend growth and margin compression. The formula approach fits the skill's wider rule that projection cells must be Excel formulas, since the model has to flex when scenarios toggle or assumptions change.